The build-connector skill in Anthropic's Small Business plugin ranks one discovery result above all others: a match among Claude's native connectors or in the MCP Registry. Its discovery file calls such a match the answer and the best outcome. From that point, guiding the business owner through connecting it is the whole job. The search of Zapier connections, which is next in the skill's order, takes place only when neither check turned up a match.